**`org:billing_attribution` (deprecated)**

`org:billing_attribution` is a deprecated scope that may be listed on the **Permissions** tab of an OAuth app used for Linked billing, a Claude Platform beta feature. If the tab lists it, removing it can't be undone. The scope that an app gets from selecting **Bill and link to organizations** at creation is `billing:attribution`, which lets it bill your customers.